Two hosts, `claude.ai` and `downloads.claude.ai`, are left off the list when you build an egress allowlist for the Kubernetes pod of Claude Code's self-hosted Agent Proxy; the proxy's other documented outbound paths go on it. An allowlist is only for setups that need one. The default approach works the other way around: allow outbound traffic, and block the address ranges that sessions have no need for. Under either approach to outbound access, a pod with a cloud identity of its own still needs a route to the endpoint serving its credentials.